**Why Admin API keys are missing from a key listing, and how to filter by type**

A request to `GET /v1/organizations/api_keys` in the Claude API leaves out Admin API keys unless the caller asks for them. The kinds of key that this List API Keys endpoint distinguishes are `"user"`, `"service_account"`, `"legacy_workspace"` and `"legacy_admin"`. To narrow a listing to particular kinds, pass those values in the type filter, an optional query parameter that accepts an array and is named `key_types[]`.